**I've been a Zip admin for a while, and people constantly ask me why a request went where it did. Does the Claude plugin show anything about setup and routing, or just transactions?**

It covers setup too. The Zip plugin in the Claude Marketplace can inspect workflow configurations and intake forms to show how requests are routed, which speaks to the question your colleagues keep raising. Its listing also says Claude can search the catalog and browse company settings in Zip, naming departments, locations, GL accounts and categories, along with other company settings. The plugin connects to your own Zip account, so this browsing happens with your data and under your Zip permissions.